# Review checklist for a Claude for Manufacturing HTML artifact

This checklist restates rules from `shared/artifact-style.md`, the file that defines the shared "house look" for HTML pages (artifacts) produced by the Claude for Manufacturing plugin in Anthropic's anthropics/claude-plugins-official repository.

**Shared system**
- The style file was read before the artifact was built.
- The skill introduced no palette of its own, so the page reads as the same product as every other page from the plugin.

**Purpose**
- The page works as an operating tool for a plant, in the way a cost-basis sheet, bad-actor ranking, data quality report or morning production report does.
- Legibility and defensibility were chosen over flash. There is no hero banner and no marketing gradient. The guide's standard is "A shop drawing, not a landing page."

**Type**
- The display font appears only in page titles and section headers, at weight 600.
- All prose is in the body font.
- Each number sitting in a column is in mono. That covers counts, quantities, minutes, currency, part numbers, work order numbers and dates in a table.
- Mono columns are paired with `font-variant-numeric: tabular-nums`.
- Part and work order numbers are treated as identifiers, so that `PN-4471-B` is distinguishable from `PN-4471-8` at a glance.

**If the page is a live dashboard**
- It is either Operations or the Quality Register, the only two live dashboards.
- It is published to the user's own Claude artifact store and updated in place, as `live-dashboard.md` specifies.
- That store is treated as neither Microsoft 365 nor a system of record.
- Every style rule above still holds, because the guide applies to both dashboards unchanged.